Finding out what role someone holds in a specific Workspace takes one request to the Claude API. Send `GET /v1/organizations/workspaces/{workspace_id}/members/{user_id}` with that Workspace's ID and that user's ID filled in. The JSON that comes back includes the role as a string, which is `"workspace_admin"` in Anthropic's example. The endpoint is Get Workspace Member, and the field to read is `workspace_role`.